Once a technical design is settled in the Harness Loop plugin by Thinh Le, its slices are implemented against the contracts on record. Work proceeds in parallel, with a single builder assigned to each area, and the as-built contract is recorded. This third stage of the five-stage loop is carried out by the skill `harness-write`.